**Decision guide: four situations in the social-content-engine skill**

The gotchas file for social-content-engine, a skill in Anthropic's small-business plugin, prescribes a response for each of the situations below.

**Does the owner want more posts, and does a calendar already exist?**
If so, Claude is to extend it. That means opening the calendar before anything else and reporting three things: posts published since the last run, posts still scheduled, and the date on which the gap starts. Claude then proposes picking up at the gap and confirms the cadence, as in "I'll extend from Jul 7. Same cadence, three a week?"

**Is a post going to present a price as reduced?**
The answer depends on Shopify's `compare_at_price` field. When it exists and is genuinely higher than the current price, the post may say "was X, now Y". When it is absent or not higher, that claim is not allowed.

**Has the owner explicitly asked for a Canva version of an email?**
The skill tells Claude to redirect rather than produce the design. The suggested reply explains the reason, points to an alternative and offers help:

> "This skill keeps emails as text-only because the Canva email path produces placeholder graphics. If you want a Canva-designed email, build it directly in Canva and I can help you write the copy here."

**Has the Canva API quota been hit even though the run was budgeted?**
Looping on retries is the wrong response. Claude is to halt, surface the progress made so far, and leave the next move to the owner. The options to put forward are reducing to a single candidate per row, waiting an hour, or continuing to captions using what has already been generated.